The tres-rollup-review skill, part of the TRES Finance plugin for Claude Code, measures how many sub-transactions a rollup rule would claim and flags problems with the rule. Its scope covers live rules only, and it counts just two statuses as live: Active and Pending. DISABLED rules are superseded versions, so the skill instructs Claude never to query them, never to compare another rule against them, and never to flag them.